Unexpected disconnects are what a Zoom RTMS integration gets when it does not handle heartbeats, so the ping/pong exchange should be handled per protocol. Two related practices sit beside it: each stream or session reference should have a single tracked active connection, and reconnection should be implemented as an explicit strategy. All three appear under step 5, "Confirm Connection and Heartbeat", in the RTMS 5-Minute Preflight Runbook of the partner-built Zoom plugin for Claude.